An Owner at a clinic network pushes a set of Claude Code restrictions from claude.ai. The IT administrator sees that staff running local Cowork tasks in Claude Desktop aren't affected by them at all.

Cowork (local mode) runs Claude Code on the member's computer, so Claude Code's managed settings apply to Cowork tasks as well as to the terminal. Cowork tasks read those settings only from the computer itself: a `managed-settings.json` file, or a Claude Code policy from the device management tool. Server-managed settings, the ones an Owner delivers from claude.ai, never reach a Cowork task. The administrator should keep the file or device policy on every computer, even when claude.ai delivers the same keys.

Claude Desktop, not the task, reads `cleanupPeriodDays`, so that key works differently. If the Claude Desktop policy sets `requireCoworkFullVmSandbox` to `true`, the other managed settings stop applying to Cowork.